The error code `async_tools_unsupported`, paired with a message that contains `does not support async tools`, points to a model problem in Claude Managed Agents (beta, header `managed-agents-2026-04-01`). It comes back with status 400 while a session is being created, and the message names the model that lacks async tool support. Two fixes work: switch to a model that supports async tools, or leave `async_tools` out of the request (`asyncTools` in Java and PHP, `AsyncTools` in C# and Go).